**A one-line model swap that changes behavior**

A team updates the model name in its TypeScript service from Opus 4.7 to Claude Opus 5 and touches nothing else. The requests never mentioned extended thinking, and on Opus 4.7 (as on Opus 4.8) that silence kept thinking off. After the swap, those unchanged Claude API requests run with adaptive thinking, since thinking is on by default on Claude Opus 5. The new behavior matches what the team would get by writing the field explicitly:

```typescript
thinking: { type: "adaptive" }
```